Writing a small HTTP wrapper for his team's operations tooling, Marek reaches the function that retires a tunnel's CA certificate. He has to decide which request headers the function exposes as options and which it always sends.

The Archive Tunnel Certificate endpoint of the Claude API's Tunnels API, `POST /v1/tunnels/{tunnel_id}/certificates/{certificate_id}/archive`, accepts three Anthropic headers:

- `anthropic-version`, an optional string.
- `anthropic-workspace-id`, an optional string.
- `anthropic-beta`, an array of beta names.

The first two can be optional arguments in his wrapper. The third should be fixed, because the Tunnels API requires `anthropic-beta` to carry `mcp-tunnels-2026-06-22`:

```
anthropic-beta: mcp-tunnels-2026-06-22
```

The Tunnels API is in research preview and may change without a deprecation period, so Marek should expect to revisit the wrapper.